Checking by hand each morning whether last night's catalog-cleanup agent ran is how a public library consortium's developer currently spots failures. A page from the monitoring stack would be far better.

Self-hosted Claude Managed Agents ships an alert rule for this case, which fires when a scheduled run starts no session. Setup takes two steps: send the server's metrics to Prometheus, then load the `CMAScheduledRunsMissed` rule from `monitoring/prometheus-alerts.yaml` in the release's archive.

When the alert fires, the developer looks for `deployment_id` in the server's log to learn which scheduled deployment missed its run. The rule covers runs that start no session. A run whose session starts counts as a success even if a model call later fails, so this alert doesn't confirm the catalog work was finished.